# Self-test: does this code need an edit on `anthropic` Python SDK 1.x?

SDK 1.x for Python uses `httpx2`, a fork of `httpx` with the same classes and behaviour. Assume the application below has not called `httpx2.alias_httpx()`, the function that redirects `import httpx` to `httpx2` for a whole process. Decide for each case before reading the answer.

**Case 1.** A handler catches `APIStatusError` as `err` and reads `err.response.headers`.

*No edit.* The response is an `httpx2` object whose attributes are identical to the old ones. The same holds for attribute reads on `APIConnectionError.request`.

**Case 2.** The handler tests `isinstance(err.response, httpx.Response)`.

*Edit.* Name `httpx2.Response`. A check on a connection error's request names `httpx2.Request`.

**Case 3.** An event hook on the custom `http_client` is declared like this:

```python
def log_response(response: httpx.Response) -> None:
    print(response.url)
```

*Edit the annotation only.* Hooks receive `httpx2` requests and responses, and the body works as written.

**Case 4.** A low-level call such as `client.get` or `client.post` passes `cast_to=httpx.Response`.

*Edit.* The type involved is now `httpx2.Response`, with the same attributes.

**Case 5.** A test builds `httpx.Client(transport=httpx.MockTransport(handler))` for the SDK.

*Swap the import.* The result is `httpx2.Client(transport=httpx2.MockTransport(handler))`, with a handler from `httpx2.Request` to `httpx2.Response`. No alias is required, unlike `respx`, which patches `httpx`.

**Case 6.** The application enables Sentry's `httpx` integration or OpenTelemetry's `HTTPXClientInstrumentor`, and it starts without errors.

*Edit, despite the clean start.* These tools no longer see the SDK's requests. Call `httpx2.alias_httpx()` at the top of the entry point, before the instrumentation library or `httpx` is imported.